A support lead at a spreadsheet-formula assistant has a message ID in hand and wants to read the exchange behind it. The read request to Claude Platform returns a 404 error.

Where the company offers Enterprise Frontier Safeguards (EFS) to its customers, the next move after a 404 on reading a message depends on who holds the bucket:

| Who holds the bucket | What happens next |
| --- | --- |
| The platform | Look for the message's Transcript in that bucket. |
| The customer | The customer reviews it. |

So the support lead first checks whose bucket is involved. If it's the company's, the Transcript is looked up there. If it's the customer's, the review goes to the customer. Retrying is not always a way out, because in some cases it doesn't clear this 404.